**Zendesk MCP Bridge: What the Plugin Does**

Zendesk MCP Bridge is a plugin listed in the Claude marketplace. Its listing summarizes it in one line: "Triage, investigate, update and report on Zendesk tickets." The plugin brings live Zendesk Support workflows into Claude, so the work is done on current ticket data from inside Claude.

Access runs through the user's own Zendesk identity. The plugin uses the person's existing Zendesk account together with the permissions attached to that account.

The listed capabilities can be sorted into two groups. The first covers reading and understanding tickets. A user can prioritize the tickets assigned to them, investigate a ticket's conversation and its history, and create support summaries from live ticket data.

The second group covers writing and changing things, and each item in it carries a qualifier. Replies and internal notes are drafted for approval. Ticket updates are described as controlled. Bulk maintenance can be previewed before it is applied, which lets the user see the planned changes first.

Set beside the four verbs of the summary line, prioritizing assigned tickets corresponds to triage, and reviewing conversations and history corresponds to investigation. Drafting, controlled updates and previewed bulk maintenance fall under updating, while support summaries are the reporting part.